Webhook events aren't sent when an enforcement action (a restriction or ban from Anthropic) opens or ends on a Claude Platform user profile. Detecting these changes takes polling. List your user profiles at regular intervals, then compare each profile's `enforcement_status` and `enforcement_actions` with what you saw last time. A profile that drops out of a list filtered to `restricted` and `banned` either shows no open action anymore or was deleted.